**Q: Our project is all Tailwind. I believe the design playground's prompt is meant to use Tailwind classes in that case rather than plain CSS properties. Have I got that right?**

You have. The design-playground template, from the playground skill in the Playground plugin (GitHub repository anthropics/claude-plugins-official), tells Claude to fit the prompt output to the styling approach the user works in. The prompt output is the text a playground generates for you to copy back into Claude. The template's wording is: "If the user is working in Tailwind, suggest Tailwind classes. If raw CSS, use CSS properties." For your project the instruction is to suggest Tailwind classes, while for a project written in raw CSS it is to use CSS properties.